**Why Claude Code still prompts for `.claude` edits after a rule was added**

Someone who adds `Edit(.claude/**)` to `.claude/settings.json` or `~/.claude/settings.json` will find that Claude Code handles writes to that folder exactly as before: a prompt in `default` mode, for example, or a denial in `dontAsk`. The reason is ordering. `.claude` is a protected path, and the safety check for such paths comes first, ahead of any allow rule from settings. As a result, `permissions.allow` entries in settings files cannot pre-approve a protected-path write.